**Which symptoms mean my Claude Enterprise MCP tunnel needs the research preview upgrade and not an ordinary fix?**

Two symptoms send you to the "Upgrading from research preview" procedure.

The first is in claude.ai: the tunnel's page has no **Connect tokens** section, because the tunnel is from the research preview.

The second is a setup error:

```
this release runs chart 2.x, and this is chart 3.x
```

If you want chart 3, which has `tunnel` in the Helm chart address, follow the upgrade procedure with a new `values.yaml`. If you'd rather stay on chart 2, use the chart address with `mcp-tunnel`, whatever your install's name, and leave `tunnel.connectTokenSecret` out of your values.